Attendance at Leila's community pottery classes has dropped, and she wants fresh ideas. Her worry is a list that repeats the weekend discount she already tried without success, or ignores the fact that the kiln room holds only eight people.

The XMemo plugin for Claude, which gives Claude a user-owned memory shared with other AI tools, includes a skill called brainstorm. It runs a structured brainstorm grounded in XMemo, in a set order. First it recalls prior goals, constraints, decisions, and failed approaches. Then it generates distinct options, tests them, and converges on a direction that the user approves. For Leila, the room limit is a constraint and the discount is a failed approach, both kinds of item that the recall step covers. The last step leaves approval of the direction with her.